**Q: I've been told the Confidence plugin for Claude Code is read-only, so I can look at my feature flags but not change them. Is that right?**

No, the plugin can change flags as well as view them. The Confidence plugin connects Claude Code to the Spotify Confidence platform via MCP (Model Context Protocol) servers, and that connection supplies tools for six operations on feature flags: create, list, update, resolve, target and archive. Listing flags is only one of these. From Claude Code you can also make a new flag, update an existing one, target it, resolve its values, or archive it. The plugin's listing in the Claude plugin marketplace names all six operations.